**Q: If an outside contractor is a Slack guest in our channel, do my full-time teammates get different treatment from Claude than the contractor does?**

Claude Tag's guest policy isn't applied person by person. The `guest_policy` setting in the Claude Tag API (beta, for Claude Enterprise organizations only) decides what Claude does for everyone in the channel during the time a Slack guest is in it. With `{"type": "restrict"}`, for instance, Claude doesn't answer your employees either while the contractor is there.

Shared channels add a caveat. When a channel is shared through Slack Connect or across an Enterprise Grid, the policy's guest restrictions can apply even if no guest is present.